**Q: So when Anthropic's test selection service dropped job results during those daily restarts, CI still ran and nothing untested shipped, correct?**

Correct, according to Sachin Malhotra, who stressed this point in September 2026. Daily restarts caused the service to fall gradually further behind. When it lagged by more than an hour, which happened several times, many job results went unrecorded by the listener, the component that records results from every CI run. CI still ran on those pull requests, and no untested code was pushed to production. The effect was that the selector, which chooses the tests for each pull request, made its decisions from stale data. Mostly this meant running tests that were already very flaky or failing across the board.